Linked billing (beta) in Linear lets a Claude Platform organization that Anthropic bills directly pay Anthropic for its Claude usage in Linear. Two ways of paying are available: an existing Anthropic commitment, or pay as you go. Linear's Claude Marketplace listing adds two limits. Some credits can't be used, and any subscription that Linear charges is billed separately.